The files for Hana's forecast are scattered. Her spreadsheet model is on the desktop, last quarter's assumptions memo is in Downloads, and the headcount plan for her software startup is buried somewhere else. She also has no tidy place for whatever Claude produces.

A working folder in the Claude desktop app solves both problems. It is a single folder on her machine that Claude uses for input and output. Hana drags the files Claude will use into one folder: the driver model (her forecast model built on business drivers), last quarter's assumptions memo and the headcount plan. Then she gives Claude access to that folder in the Claude desktop app. Claude reads from it during the task, and it writes its results back to the same place, namely the extended model, the scenario tabs and the memo.